Protecting a credential file from commands that run in Claude Code's sandbox comes down to one question: does the credential still need to work through the sandbox proxy? If it does, configure it under `sandbox.credentials`. If the goal is only to keep sandboxed commands from reading a specific path, such as a secret that the default read policy doesn't hide, add that path to `sandbox.filesystem.denyRead`.